**Q: Is it true that more Runway Agent video sessions now end in a complete piece instead of a lone clip?**

Yes. Anthropic's case study on Runway reported that since July, the share of Runway Agent video sessions that become a finished piece is up about 20%. A finished piece here means multiple shots plus voice, music or an edit. The figure describes how much that share rose, so it should not be read as saying that 20% of sessions end in finished work. It relates to the measure Runway cares about most for its Claude-powered agent, which is how much of their work people trust the agent with over time, moving from single shots toward full ads and multi-shot films.